# Decision guide: should you turn on incognito chats in Claude Desktop on 3P?

An incognito chat in Claude Desktop on third-party platforms (3P) stays out of the user's history and search, and Claude doesn't use memory in it. The `incognitoChatsEnabled` key allows such chats. It is off by default and needs Claude Desktop 20.10192.0 or later. Four questions settle the choice.

**Must your organization keep users' conversations?** If so, leave the key unset. Deleted incognito chats can't be recovered. The app removes them from the device when it quits or restarts, when the user signs out, and at the next start after a crash. While the app stays open, it also deletes an incognito chat that nobody has used for 30 days, or for the number of days in `chatSessionRetentionDays` when that key is set.

**Do you rely on OpenTelemetry for visibility?** Your OpenTelemetry collector receives nothing about incognito chats.

**Do you expect content to stay on the device?** It doesn't. Your inference provider receives what any chat sends, and a connector receives the calls that Claude makes to it.

**Are the devices current?** Update them before you set the key to `true`, since earlier versions don't recognize it.

The decision can be reversed, with a limit. After you turn the key off again, nobody can start a new incognito chat. Those already open carry on, and the app still deletes them.